The audio format for a Zoom Video SDK virtual microphone on Windows is fixed on five properties. Data is PCM, meaning uncompressed. Samples are 16-bit signed values in little-endian byte order, and there is one channel (mono). The sample rate is 32000 Hz. On that last property the Zoom plugin's Send Raw Audio example adds a warning marked as important: "The SDK requires exactly 32000 Hz sample rate."